# `/hookify` With and Without Arguments

The hookify plugin, published in anthropics/claude-plugins-official, turns unwanted behaviors into hook rules through its main command, `/hookify`. The argument to the command is optional, and its presence decides how the behavior is found.

| | With an argument | Without an argument |
|---|---|---|
| Example | `/hookify Don't use console.log in TypeScript files` | `/hookify` |
| Starting point | The user's specific instructions | Frustration signals in user prompts |
| Who reads the conversation | Claude, for added context and examples of the behavior | The conversation-analyzer agent |
| Range | Last 10-15 user messages | Last 20-30 messages, no further back unless explicitly asked |

An explicit instruction does not remove the conversation from the picture. The command still has Claude review the recent user messages and look for cases where the behavior happened.

In the empty case, Claude uses the Task tool to launch the conversation-analyzer agent with `subagent_type` set to `"general-purpose"`. The agent's prompt directs it to read user messages for four signals:

- explicit requests to avoid something, such as "don't do X"
- corrections or reversions, where the user fixes Claude's actions
- frustrated reactions, such as "I didn't ask for that"
- repeated issues, meaning the same problem more than once

The agent returns a structured list. Every finding carries a category for the type of issue, the tool involved, a pattern to match (either a regex or a literal), the context of what happened, and a severity of high, medium or low.